# Choosing a surface: desktop app, VS Code, Claude Tag or Remote Control

Claude Code 2.1.285, dated September 29, 2026, changed what four ways of reaching Claude can do. Match your situation to one of them.

**You are in a terminal and want the Claude desktop app.** The release added the `--desktop` flag. Alone, it opens the app on the current directory. Paired with a session flag, it opens the app on a session:

```bash
claude --desktop
claude --desktop --continue
claude --desktop --resume <id>
```

**You are in VS Code and want Claude to look at errors it didn't just cause.** The VS Code extension gained an on-demand diagnostics tool. Claude in the panel can use it to read whatever errors and warnings the Problems panel currently shows, whenever that is useful and not only directly after a file edit.

**You want to message Claude directly through Claude Tag but have no Claude Code seat.** Direct messages were opened to members on an Enterprise plan who hold a Standard or Usage-Based Chat seat and also have Cowork. Both conditions apply to that group: the seat and Cowork. A seat that includes Claude Code stopped being required.

**You are working from a Remote Control client and need `/claude-api`.** That combination was closed off: from 2.1.285, Remote Control clients cannot run the command.